The `anthropic-beta` header is what to inspect when a Claude API user profile response lacks both `enforcement_status` and `enforcement_actions`, the fields that report Anthropic's restrictions and bans on an end customer's profile. If the header includes `user-profiles-2026-09-04` or any earlier user profiles beta, both fields are omitted, and the `enforcement_status[]` list filter returns a `400`. Take that one beta out of the header and leave any other betas in place.